A museum's digital team runs two agents. One, on Claude Opus 5, restructures the collection website. The other, on Claude Haiku 4.5, looks up object records and patches small scripts. Both can ask a stronger model for a plan, and the team wonders whether each needs prodding to do so.

That consult is the advisor tool, a beta feature (Messages API tool type `advisor_20260301`, beta header `advisor-tool-2026-03-01`) in which an executor model doing the task calls a higher-intelligence advisor model mid-generation.

The two executors start from different habits. Opus executors typically call the advisor at an appropriate rate with no additional prompting. Claude Haiku 4.5 applies the default guidance conservatively. Its low call rate is appropriate for research and lookup work such as the record searches, but it gives up quality on coding work such as the script patches, where an early consult is reliably worth its cost.